**Why only one workspace has Access Transparency records**

*Hi all! We turned on Enterprise Frontier Safeguards in one customer-facing workspace, and I figured that would give us access records across the organization. Will our other workspaces get them too?*

They won't get them from that change. Access Transparency, the Compliance API record of access to your data by Anthropic personnel, turns on for that workspace only. Your other workspaces get no records unless Access Transparency is already on for your whole organization.

This per-workspace rule applies when you offer Enterprise Frontier Safeguards (EFS) to customers, in the organization that carries their traffic. It is the same on Claude Platform, Claude Platform on AWS, and Claude Models on Google Cloud (Anthropic managed).